**When evaluation can begin around a long run**

During a lengthy dynamic workflow run in Claude Managed Agents (beta), a client watching a session that has an outcome defined will see no evaluation begin. This is expected behavior for as long as the run is running. The point to watch is the agent's turn after `workflow_run.status_ended`, which can trigger an evaluation. That turn is the agent's response to the run's ending notice, which the server delivers to the agent outside the event stream.